A longtime vim user edits her Claude Code prompts in vim mode. To remove a block of text she counts characters and deletes them piece by piece. She also winces whenever leaving insert mode drags a message that she had queued back into the input box.

Two Claude Code releases dated April 23, 2026 dealt with these complaints. Version 2.1.118 added visual mode, entered with `v`, and visual-line mode, entered with `V`, with selection, operators and visual feedback. Version 2.1.119 changed Esc so that pressing it in INSERT no longer pulled a queued message back into the input. Pressing Esc again interrupts.

On 2.1.119 or later she can select text with `v` or whole lines with `V` and apply an operator. She should remember that a second Esc acts as an interrupt.